Malik maintains the proxy that sits in front of Amazon Bedrock at his company. It was written to validate OAuth access tokens, and he needs to know what the Claude desktop app will send before employees start logging in through it.

With identity provider sign-in for Amazon Bedrock in Claude Desktop on 3P (Claude Desktop 2.7032.0 or later), the app sends the user's token as `Authorization: Bearer` on every inference request. By default that token is the OIDC (OpenID Connect) ID token. A proxy that accepts it must check that the token's `aud` is the organization's `clientId`, the value configured in `inferenceIdpOidc`.

Malik has two routes. He can have the proxy validate ID tokens with that `aud` check, or keep validating OAuth access tokens and have the administrator set `bearerTokenType` and `scopes` in `inferenceIdpOidc`.